"Write about this trail." That five-second prompt has fed a hiking app's route pages since the days of Claude Haiku 3.5. The editors expect several warm paragraphs covering scenery, difficulty and parking, though the prompt never says so. The developer moving the job to Claude Haiku 5.5 asks whether the wording can stay.

It should be reviewed. Claude 4 and later models, which include Claude Haiku 5.5, have a more concise, direct communication style and need explicit direction. Prompts written for Claude Haiku 3 or Claude Haiku 3.5 may leave expectations unstated.

The developer spells them out: "Write three paragraphs in a warm tone. Cover scenery first, then difficulty, then parking." Prompting also matters because requests to Claude Haiku 5.5 should omit `temperature`, `top_p` and `top_k` and guide behavior through the prompt instead.